**One of our suppliers priced by the lot and skipped a quantity we asked about. I'm curious how claude-for-manufacturing stores something like that.**

The supplier bid record has a `breaks` list with one entry per quantity break the request package asked for, including breaks the supplier did not price, so the skipped quantity still appears. Under the plugin's supplier-bid contract, each entry's `unit_price` is null when the supplier quoted a lot, a range or nothing. The `as_quoted` field keeps the supplier's words verbatim, such as *"$240 per lot of up to 100 pcs"*. The fields `lead_time_first_article` and `lead_time_production` are recorded as stated, with their unit and named start event, as in *"5 working days from receipt of parts"*.